Whether setup of the `product-legal` plugin starts, resumes or is skipped depends on the state of its CLAUDE.md config. A fully populated file means setup is skipped unless the user passes `--redo`. Leftover `[PLACEHOLDER]` markers without a pause comment mean the template was never completed, so Claude offers a fresh start or a resumption at the placeholders. A `<!-- SETUP PAUSED AT: -->` comment leads to an offer to resume from that section, and a missing file starts the interview. This is the cold-start check of the `cold-start-interview` skill in Anthropic's anthropics/claude-for-legal repository.